**Which parts of a Messages API conversation don't count when web fetch decides whether a link is usable? I keep guessing wrong.**

Three kinds of content can't make a URL fetchable by themselves. The first is text that Claude wrote. The second is the system prompt. The third is output from other server-side tools, for example code execution, the MCP connector, or tool search. So a link printed by the code execution tool doesn't qualify, even though it sits in the conversation. What does qualify is a user message, a client-side tool result, or a previous web search or web fetch result. The system prompt surprises people most: if you keep a URL there and want the web fetch tool to open it, repeat that URL in a user message.